**Decision guide: where to spend engineering effort, as Rakuten decided it**

A company deploying AI agents has to choose which layers to own. Yusuke Kaji, General Manager of AI for Business at Rakuten, explained to Anthropic how Rakuten answered that question after adopting Claude Managed Agents. His account sorts into three decisions.

**Should engineers keep managing the execution layer?** Rakuten's answer became no. Once Managed Agents took over scalability and reliability, Kaji said, "managing the agent execution layer is not our core objective."

**Where should that talent go?** Kaji named what differentiates Rakuten: the agentic experience itself and the safe, governed integration of agents with corporate systems. He described the delivery pace as each specialist agent deployed within a week. The agents handled long-running tasks for engineering, product, sales, marketing and finance, generating apps, proposal decks and spreadsheets inside sandboxed environments.

**Which steps go to agents, and which involve people?** One Rakuten product shows the split that Kaji described. Collecting feedback went to an agent, which chatted with users about their needs and pain points and turned the conversations into tickets. Triage could go either way, to a second agent or to human colleagues. For the tickets Rakuten decided to take on, people and agents worked together to finalize the PRD (product requirements document), wireframe or prototype, and they iterated quickly until the success criteria were met.